**Preserved thinking**

Preserved thinking is the Claude Platform topic that explains why editing earlier conversation turns can return a 400 error when thinking blocks are sent back to the API. It is relevant to Claude Opus 5.6 (`claude-opus-5-6`), where adaptive thinking, the mode in which the model decides how much to think, is always on. Two conditions describe the case: the request returns thinking blocks, and a previous turn in the conversation has been changed.